A commercial lawyer receives a long master services agreement (MSA) from a customer's counsel and has to mark it up by Thursday. She does all her drafting in Word and does not want to paste sections into another window and copy the edits back. Anthropic presents Claude for Microsoft 365 to legal teams for this kind of work, on the premise that "Word is where legal work gets done." Inside Word, Claude handles full redlining with tracked changes, so its edits show as revisions. It also handles document comparison and MSA-scale review, all without leaving the document. Anthropic's Claude for legal teams page adds that counterparty paper, such as the draft she received, can be reviewed against her team's playbook with tracked changes.